Token counting is GA on Amazon Bedrock as a platform, but its status for Claude Fable 5.2 and Claude Mythos 5.2 on Bedrock is unconfirmed. Unconfirmed means that support has not been verified either way, so the feature is neither known to work nor known to be missing. Bedrock serves these two models only on the `bedrock-runtime` endpoint, which is why the platform-wide status doesn't answer the question for them.